A single wrong code example sank an otherwise sound answer. The reply explained correctly that an API key can come from an environment variable or be given when creating the client, and its Python code was right, but its TypeScript followed OpenAI's SDK rather than Anthropic's. Reasoning that incorrect SDK usage could mislead developers, the judge model returned `<is_correct>false</is_correct>`. That judge was Claude 3.5 Sonnet, in the recorded end-to-end evaluation of the Claude Cookbook's retrieval augmented generation (RAG) guide from July 2, 2024.